A sales coach has seen plenty of AI-written account plans that cite correct facts and still leave a rep unsure what to do next. He wants to know whether any vendor chose its model on the usefulness of the plan itself.

Tome did, according to Anthropic's case study. Ves Stoyanov, Head of AI at Tome, noted that Claude cited documents better and handled more input than the other models Tome compared, but he ranked one advantage above those: "Most importantly, the quality of the sales strategies Claude generated was higher— they were more coherent and actionable." That result decided Tome's evaluation for its AI sales assistant. In Stoyanov's words, "So for helping reps strategize how to approach target accounts, Claude was the winner."